**Using Claude in Slack without a Claude account**

Slack users with no Claude account can still use Claude in a connected workspace by default, and every participant in a channel where the app is present may address it. Direct messages from members who never connected an account can, under these conditions, be charged to the organization. All of this holds while the Claude Tag access toggle remains off, which is its default setting for Team organizations and Enterprise organizations alike.